**Protecting retrieved data during a long tear-sheet session**

Context degradation in long conversations is the risk that S&P Global's tear-sheet skill, in the anthropics/financial-services repository, cites for saving data to disk. Its rule for Claude is to store results right after every query step rather than later, using the intermediate files that the audience reference file's query plan specifies. Before any querying, the working directory for those files is set up with this command, which creates `/tmp/tear-sheet/`:

```bash
mkdir -p /tmp/tear-sheet/
```